Farah's parser broke. She is a backend developer at a language school, and when she started a memory reorganization job she named the model with just its ID. Her code expected to read that same plain ID back, and it got something structured.

This is the documented behavior of the Claude API's beta Dreams feature. A dream is an asynchronous job that uses past sessions to produce a reorganized version of a memory store, and it runs on the model from the request that created it. The dream uses that model for all of its work.

The response always gives the model as an object, `BetaDreamModelConfig`, even if the request gave only a model ID. Farah changes her parser to treat the model in every dream response as an object, whichever form she sent to `POST /v1/dreams`.